The scientific-problem-selection skill in Anthropic's Bio-Research plugin includes startup founders among its users. It suggests they apply it at company inception, for pivot decisions and for investor pitches. Their focus in the nine-skill framework is Skills 1-4 (ideation through parameters) plus Skill 8 (communication). Initial planning takes 1-2 weeks, and the skill advises revisiting it quarterly.